**If the runner isn't meant to calculate dollars, who does? We don't have the full viewer installed on this machine.**

In a `/claude-api build-eval` eval, the runner never computes `cost_usd`; it stores `model` and `usage` per row. With the full viewer on disk, the viewer derives cost. Without it, cost is worked out when results are reported, using current model prices. Cache writes count at 1.25× the input price, while the cache-read price differs by model, so use the figure for the model on the row.

Should you add the viewer later and evaluate a model that's missing from its built-in price table, supply the rates in `.claude/hillclimb/<flow>/_state.json` with a map of this shape:

```
prices: {model_id: {in, out}}
```